**Troubleshooting: the `ant` CLI seems to act as the wrong organization or workspace**

*Symptom.* You signed in to Claude Platform with `ant auth login`, but you are unsure which account the `ant` command-line tool is using. Perhaps a list of resources looks unfamiliar, or you are about to reuse the login in a `curl` call to the Claude API and want to check it first.

*First check: the login itself.* Run:

```bash
ant auth status
```

The command confirms the organization and the workspace that the CLI is logged in to. Compare both with the ones you intended to use.

*Second check: an override.* Credentials from `ant auth login` can be overridden by an environment variable. The same status command covers this case, since it issues a warning when a variable is taking the place of your login. Read the output for that warning even when you remember logging in correctly.

*Third check: the token your script sends.* If a script obtains its token with the following command, the value belongs to the active profile of the CLI:

```bash
ant auth print-credentials --access-token
```

*A cause you can usually set aside.* A token that has aged out is handled by the print command at the moment it runs. When the active profile's access token has expired or is about to, `ant auth print-credentials --access-token` refreshes it first and then prints it. A token that was copied into a file earlier does not pass through that step, so run the command again for a current value.